`pod-security.kubernetes.io/enforce=restricted` and `pod-security.kubernetes.io/enforce-version=latest` are labels applied to both namespaces of a self-hosted Claude Managed Agents install on Kubernetes. The server's namespace gets them right after it is created:

```bash
kubectl create namespace cma-server
kubectl label namespace cma-server pod-security.kubernetes.io/enforce=restricted pod-security.kubernetes.io/enforce-version=latest
```

The sandboxes' namespace, `cma`, receives the identical pair of labels when you create it.